**Q: Our ops lead thinks a server clock that's a few minutes off can't break Claude API federation, since the token is properly signed. Is he right?**

He isn't. Workload Identity Federation checks time claims as well as the signature. The JWT's `exp` (expiry) has to be in the future, and `nbf` (not before) and `iat` (issued at) have to be in the past. The skew window is only 30 seconds, far less than a few minutes.

If the workload host's clock has drifted, Anthropic rejects an otherwise valid token, and the response is the generic `401` `Authentication failed`. Decode the JWT, compare those three values with the real time, and correct the host's clock.